**Quick check: `ZoomMtgEmbedded` is the CDN Client View in the Zoom Meeting SDK for web, right?**

No, that pairing is reversed. The Zoom plugin for Claude, in its Meeting SDK web reference on join timeouts and browser restrictions, distinguishes two views of the SDK. Client View is the CDN one and uses `ZoomMtg`. Component View is the npm one and uses `ZoomMtgEmbedded`. If your code refers to `ZoomMtgEmbedded`, you are on Component View. The reference includes Client View versus Component View among the quick questions to ask when someone reports "Joining meeting timeout" or a browser restriction error, so it helps to state the view correctly when you describe the failure.